No error came back when a public library's developer saved a per-tool setting for the catalog agent. She fetched the agent afterward and the setting was there, yet the tool behaved as though she had never written it.

The agent uses Claude Managed Agents on Amazon Bedrock (beta), with MCP tools from an AgentCore Gateway. She had typed `catalog__merge_records` with two underscores, while the gateway's name is `catalog___merge_records` with three.

In an MCP toolset's `configs` (C#, Go: `Configs`), the list of per-tool entries, a name that matches no tool fails silently. Nothing is rejected, and the entry still appears when the agent is read back. The real tool follows the toolset's `default_config` (Java, PHP: `defaultConfig`; C#, Go: `DefaultConfig`) instead. Reading the agent back therefore can't confirm a match. She has to compare the entry with the gateway's tool list and use the exact name found there.